**Comparison: two quantifier checks in the math-olympiad verifier patterns**

Among the checks in verifier_patterns.md, a reference file of the math-olympiad plugin (anthropics/claude-plugins-official), Patterns 35 and 58 both turn on the difference between ∀ ("for all") and ∃ ("there exists"). They apply at different moments in a proof.

| | Pattern 35 | Pattern 58 |
|---|---|---|
| Name | "Count quantifiers before diagonalizing" | "Quantifier direction on domain size" |
| Trigger | A proof is about to diagonalize against a class C using a property P | A statement is about to be called "strictly stronger" than another because its domain is smaller |
| Question | Is certifying P an ∃-statement or a ∀-statement? | Is the quantifier ∀ or ∃? |
| Procedure | Write the diagonalization as a formula and count alternations | Say the statement out loud with the quantifier explicit |

Under Pattern 35, needing ∀∃ to describe the witness signals a jump of one level in the hierarchy. The example is "Find an x not computed by any small circuit". Verifying that no small circuit computes x is a ∀ over circuits, which places the diagonalizer in Σ₂ and not in NP. The file gives this as the reason Kannan's result is Σ₂ᴾ ⊄ SIZE rather than NP ⊄ SIZE.

Pattern 58 concerns strength rather than level. Over a smaller domain D, "∀ S ∈ D, φ(S)" is weaker, because shrinking D drops requirements and leaves fewer obligations. Over a smaller D, "∃ S ∈ D, φ(S)" is stronger, because shrinking D drops witnesses and leaves fewer candidates. A backwards strength claim is one that swaps these two directions.